A presentation specialist at an investment bank checks every deck for tiny footnotes, mismatched font sizes and too many colors. She wants to know what formatting to expect from rival-comparison slides that Claude drafts.

The competitive-analysis skill in Anthropic's anthropics/financial-services repository says typography is set explicitly rather than left to defaults. Slide titles are 28-32pt bold, section headers 18-20pt bold, and body text 14-16pt, never below 14pt. Table text is 14pt, and sources and footnotes are 14pt in gray. The same element type keeps the same size throughout the deck. Tables have a bold, light gray header row, right-aligned numbers, left-aligned text, and enough cell padding that text doesn't touch borders. Color is limited to 2-3 muted colors at most (navy, gray, one accent), with the same meanings throughout.